**A landscape appendix, faint print and hundreds of pages**

Each of those traits has a fix before the file goes to an active Claude model such as `claude-opus-5-6`. Turn rotated pages upright. Provide a copy in which the print is clear and readable, set in standard fonts. Break an oversized document into smaller chunks if its size calls for it; requests with large PDFs can fail short of the page limit, even through the Files API. These steps are among the recommended practices for PDF support in the Claude API.